**How-to: handle Claude API failures in a Bash script that calls `ant`**

A script needs to know how a failure is signaled and where the details go. When the Claude API returns an error, the `ant` CLI exits with code 1. It prints the method, the URL and the response status, then the response body, and sends every part of that report to stderr.

Begin with a two-command chain. The first line stores the first Claude Managed Agents agent ID from the list, and the second lists that agent's versions:

```bash
FIRST_AGENT=$(ant beta:agents list --transform id --raw-output | head -1)

ant beta:agents:versions list --agent-id "$FIRST_AGENT" --format jsonl
```

Command substitution captures stdout, so an API error report does not end up inside `FIRST_AGENT`.

Next, branch on the exit code and shorten the report. `--transform-error` is the counterpart of `--transform` for error responses, just as `--format-error` is the counterpart of `--format`. To try the failure path, use an ID that belongs to no agent:

```bash
if ! ant beta:agents retrieve --agent-id agent_011CZZVDfwpymJkThABEftc3 \
  --transform-error error.message --raw-output 2> err.txt; then
  cat err.txt
fi
```

The redirect saves stderr, and `err.txt` then holds two lines:

```text
GET "https://api.anthropic.com/v1/agents/agent_011CZZVDfwpymJkThABEftc3": 404 Not Found
Agent not found.
```

Here `--transform-error error.message` reduced the response to one field, and `--raw-output` printed it with no quotes. Do not assume that the saved text is always this short. If the transform finds no match in the error response, the CLI falls back to printing the whole body.